After registering OAuth credentials in a vault, a Python developer still has to tell a Claude Managed Agents (beta) session to use them for MCP tools that require authentication. That happens when the session is created, by placing the vault's ID in a list next to the agent and environment IDs:

```python
ids = [vault.id]
session = client.beta.sessions.create(
    agent=agent.id, environment_id=environment.id, vault_ids=ids
)
```

On Amazon Bedrock, code like this may need changes, as most session samples do. The keyword that receives the list is `vault_ids`.